`write:rbac_groups` gives an Enterprise Admin API key control over groups in Claude Enterprise: it can create a group, rename it, delete it, and add or remove its members. The matching read scope, `read:rbac_groups`, returns groups and the people in them. Both belong to Admin API user management. The write scope doesn't include the read endpoints, so select `read:rbac_groups` as well if the key must view groups.